**Wrapper method forgot something for our multi-workspace key**

*Swapped a single-workspace key for one that isn't tied to any particular workspace. Ruby SDK. What must my request helper add?*

It has to name the workspace. When an API key isn't scoped to one workspace, the Anthropic Ruby SDK takes a `workspace_id:` argument, and that argument belongs on each `create` call. Workspace IDs have the form `wrkspc_...`.

```ruby
message = client.messages.create(
  workspace_id: "wrkspc_...",
  model: :"claude-opus-5-6",
  max_tokens: 16000,
  messages: [{ role: "user", content: "Draft a release note." }]
)
```

Replace the placeholder with your real ID. Since the requirement is per request, search the codebase for any `create` call that bypasses your helper and add `workspace_id:` there too. The rule applies to keys that lack a single-workspace scope, which is why your old key didn't need it.